When Claude asks for a tool to be run through the Claude API, the request sits next to its generated content in an `assistant` message, as a `tool_use` block. When your application reports the tool's output, that goes with client content in a `user` message, as a `tool_result` block. Both block types are items in a message's content array, alongside `text` and `image` blocks.